**How the Anthropic Terraform Provider Reports an Agent's `web_fetch` Settings**

The Anthropic Terraform provider, installed with the source address `anthropics/anthropic`, manages an Anthropic organization and its Claude Managed Agents resources as code. It is in public beta, so breaking changes may require configuration updates. Its `anthropic_beta_agents` data source returns agents in a read-only list called `items`, and the settings of an agent's `web_fetch` tool appear under `items.tools.agent_toolset_20260401.configs.web_fetch`.

Two nested attributes at that path answer separate questions. The first, `permission_policy`, is the permission policy for tool execution. It contains three read-only attributes named `always_allow`, `always_ask` and `auto`, and the schema lists no fields inside any of the three.

The second, `url_sources`, describes where the URLs that the tool may fetch can come from. It divides those origins among three read-only attributes:

- `client_tool_results` covers custom tools and says which of them contribute fetchable URLs through their results.
- `server_tool_results` covers the `web_search` and `web_fetch` tools and says which of the two contribute fetchable URLs through their results.
- `user_input` says whether URLs that appear in the text of user messages may be fetched.

Each of the three is null when it has not been set, and in each case null is the permissive reading. A null `client_tool_results` allows the results of every custom tool. A null `server_tool_results` allows the results of both `web_search` and `web_fetch`. A null `user_input` allows the URLs in user messages. The same holds one level up: `url_sources` itself is null when not set, which allows every source.